**Project Root (Minimal) and Project Root (Comprehensive) templates**

Project Root (Minimal) is a CLAUDE.md template from the claude-md-improver skill in Anthropic's claude-md-management plugin. It holds the project name, a one-line description, and three sections: Commands, Architecture and Gotchas. Project Root (Comprehensive) keeps all of that and adds Key Files, Code Style, Environment and Testing. The minimal version looks like this:

````markdown
# <Project Name>

<One-line description>

## Commands

| Command | Description |
|---|---|
| `<command>` | <description> |

## Architecture

```
<structure>
```

## Gotchas

- <gotcha>
````